A conversation with Claude that began outside any project can be filed into one later, and a chat that is already in a project can be taken out or shifted to another. These changes all use the dropdown opened by the three dots beside the chat name. For a standalone chat, the item to click is "Add to project," followed by picking the destination in the Move chat modal.